While reviewing a pull request for a virtual cooking class site, Hana notices that her colleague draws each cook's picture onto a canvas. She wants to know whether that is still the current way to show someone's video.

The "Singleton Hierarchy: Navigation Guide" in the Zoom plugin for Claude marks the canvas-based calls of the Zoom Video SDK for Web as deprecated: `renderVideo(canvas, userId, ...)` and `stopRenderVideo(canvas, userId)`. The pair that carries no such mark lives on the same `Stream` object, which comes from `client.getMediaStream()`. `attachVideo(userId, quality)` returns a `VideoPlayer`. `detachVideo(userId, element?)` returns `VideoPlayer | VideoPlayer[]`, meaning either one player or an array of them, so code that uses the result should allow for both.

Hana suggests this replacement:

```js
const stream = client.getMediaStream();
stream.attachVideo(userId, quality);
stream.detachVideo(userId);
```